**Context window and output limit of Claude Sonnet 5.6**

The context window and the output limit of Claude Sonnet 5.6 are both larger than those of Claude Sonnet 4.5, Claude Sonnet 4 and Claude Haiku 4.5. Thinking, the model's reasoning, from earlier turns stays in context on Claude Sonnet 5.6 and is billed as input. Long conversations through the Messages API can cost more as a result.